Versioning in Claude Managed Agents works by addition rather than overwriting. The agent object is immutable per version, so the contents of a given version do not change after it exists. When an update changes the agent, for example by replacing its system prompt, the platform creates a new version to hold the result. A session can reference the agent by ID and version number.